Ai-jen Poo, Co-founder and President of the National Domestic Workers Alliance (NDWA), described worker control over AI in a Q&A with Anthropic about the support tool Ask Aya: "My bosses are all domestic workers, elected from our affiliates. If they say no AI, it's no AI." She added that NDWA's council members are elected from the membership, and that its board of directors is as well.